The Meeting SDK React Native runbook in the Zoom plugin for Claude sets out a four-step lifecycle order for a Zoom Meeting SDK app:

1. Initialize the SDK and register event handlers.
2. Authenticate the SDK session/token.
3. Join or start the meeting or webinar with role-appropriate credentials.
4. Handle in-meeting events and network/media state updates.

This list is the runbook's third check, titled "Confirm Lifecycle Order".